Amara has finished defining a translator in the shared library of Anthropic's Agent SDK workshop (anthropics/agent-sdk-workshop), yet the support-bot exercise she is building still can't hand anything to it. The definition exists, and she hasn't connected it to her exercise.

Sub-agents, the specialists a main agent delegates to, are switched on through a breakout's configuration. In the `config.py` of any breakout, the Python list `SUBAGENTS` names the ones to enable. Amara adds hers alongside the researcher:

```python
SUBAGENTS = ["researcher", "translator"]
```

She then re-runs the breakout. From that run on, "translator" is among the options the main agent has when it calls the `Task` tool, which is how it delegates work to a sub-agent.